**Customer-facing update template in the stakeholder-update skill: what goes in it?**

Four parts. The stakeholder-update skill, part of Anthropic's product-management plugin, starts from the view that customers want to know what is new, what is coming, how it benefits them and how to get started. Its customer/external format is:

```
What's new:
- [Feature] — [Benefit in customer terms]. [How to use it / link].

Coming soon:
- [Feature] — [Expected timing]. [Why it matters to you].

Known issues:
- [Issue] — [Status]. [Workaround if available].

Feedback:
- [How to share feedback or request features]
```

New features are paired with a benefit and a way to use them, upcoming ones with expected timing and a reason to care, and known issues with a status and any available workaround.